A configuration that was never viable to attempt and a model limitation found at generation time are different facts, and Anthropic's Claude for Manufacturing plugin records them differently. The first case arises when an engineer requests a parameter that the parametric check shows is not driving the CAD model. Any variant that would have changed only that parameter gets a `status_detail` referring back to `requested_not_driving`. Instead of being logged as a failure, it is recorded by the design-space-explore skill as:

```
status: skipped
```